**Telling Claude something once for all chats**

Some guidance applies to every conversation a person has with Claude, and retyping it each time is wasted effort. Claude lets the user write such guidance as standing instructions that enter its context in each chat. The cost is space, because text that is always present always uses part of the context window. User-written instructions of this kind are called global instructions. A folder of files, a skill and Claude's memory are more flexible ways of giving standing instructions.